# How to report a vulnerability in the Anthropic SDK for Rust

The Anthropic SDK for Rust gives Rust applications access to the Claude API, and its code lives in the GitHub repository anthropics/anthropic-sdk-rust. The repository's SECURITY.md file holds the security policy, which sets out how a person who finds a security flaw should report it.

**Step 1: Keep the finding off the public issue tracker.** The policy asks anyone who discovers a security vulnerability in the project to report it responsibly. Its wording on issues is direct: "Do not open a public GitHub issue."

**Step 2: Choose a reporting channel.** Two are offered.

- Send an email to security@anthropic.com.
- Use Anthropic's HackerOne submission form at https://hackerone.com/4f1f16ba-10d3-4d09-9ecc-c721aad90f24/embedded_submissions/new.

**Step 3: Write the report.** The policy names four items and asks for as much of them as the reporter can supply:

1. A description of the vulnerability.
2. Steps to reproduce it.
3. Its potential impact.
4. A suggested fix, if the reporter has one.

The suggested fix is conditional, so a reporter who has not worked out a remedy can send the other three items.

**Step 4: Expect an acknowledgment.** Anthropic states in the policy that it will acknowledge the report. It also says that it will work with the reporter on a timeline that covers both the fix and the disclosure of the vulnerability.